**Q: I thought slash commands and skills were two unrelated systems in Claude Code. Which do I use for a reusable prompt I can trigger by typing `/something`?**

They share one mechanism. To add a reusable prompt or capability, create a skill at `skills/<name>/SKILL.md`. You invoke it with `/name`, or Claude can auto-invoke it. A skill named `review` would live here:

```text
.claude/skills/review/SKILL.md      # this project
~/.claude/skills/review/SKILL.md    # all projects on this machine
```

Files in `commands/*.md` are single-file prompts that run on the same mechanism as skills. Both forms work at project or global scope, and the project copies are meant to be committed.